The `submit-solution` skill in anthropics/cwc-workshops ends with a step called "Confirm". Once a StockPilot workshop attendee's pull request (PR) is open, Claude is to give them the PR URL and thank them. The skill also tells Claude to mention that facilitators read every PR and that the feedback directly shapes the next run of the workshop.